After rotating her MCP server's ed25519 keys, Farzana sees a webhook marked as failing its signature in the MCP Inspector web client, yet the delivery was still accepted. She suspects the check is broken.

This is the intended behaviour. When an Events subscription uses **Use the Inspector's receiver** and the server publishes signing keys in its Server Card, each delivery carries a badge in the occurrence log for the ed25519 `v1a,` signature: **v1a verified**, **v1a failed**, **v1a absent** or **v1a not checked**.

The badge is informational. The `v1,` HMAC over the signing secret that the Inspector generated stays the authority, so a delivery is never refused on its `v1a,` result. Egress IP ranges from the card are likewise shown but not enforced. Farzana can read **v1a failed** as a diagnostic for her signing setup.